To verify a vendor's bill weeks after ordering, the books need a record of the approved price and quantity. Anthropic's Small Business plugin leaves one as a coded memo filed against the vendor. The `ap-processor` skill builds it from five inputs: vendor, purchase order number, total, expected date, and the coding (account, class and job). The purchase order document, with its line items, quantities and prices, stays with `inventory-planner`. This division of ownership is set out in Step 3 of the `restock` skill.